Taking over a library-catalogue chatbot, a contractor finds a note saying "pull last week's Claude usage on Fridays" with no command attached. What does the request look like?

The organization is on Claude Console and its tooling uses the legacy Usage and Cost API, whose usage endpoint takes the reporting window as timestamps in the query string:

```bash
curl "https://api.anthropic.com/v1/organizations/usage_report/messages?\
starting_at=2025-01-08T00:00:00Z&\
ending_at=2025-01-15T00:00:00Z&\
bucket_width=1d" \
  -H "anthropic-version: 2026-10-21" \
  -H "x-api-key: $ANTHROPIC_ADMIN_KEY"
```

`starting_at` and `ending_at` bound the seven days, and `bucket_width=1d` aggregates usage by day. Two headers accompany the call: `anthropic-version: 2026-10-21` and `x-api-key`, filled from `$ANTHROPIC_ADMIN_KEY`. The endpoint is part of the Admin API, so the chatbot's workspace key won't work there. An individual Claude Console account can't create an Admin API key. New integrations should use the Usage and Cost Analytics API (beta).